Every so often, a language-learning app's conversation partner takes much longer than usual to reply, and the team can't reproduce the delay. Replies come from Messages API requests to Claude Models on Google Cloud (Google managed).

To catch slow requests in real traffic, the team can use OpenTelemetry tracing, which Claude Models on Google Cloud (Google managed) offers for the Messages API on all models. OpenTelemetry describes one request as a trace and each step of it as a span. A request can appear inside the app's own traces, linked to the user or feature that sent it, in the observability platform the team already runs. On the Google managed offering, the Messages API is the only API listed with OpenTelemetry support. Managed Agents tracing isn't listed there, which doesn't affect this app's Messages API traffic.